**`requestDisplayMode` from a click or key handler**

`requestDisplayMode` is the MCP Apps SDK `App` method that an MCP App view (a rendered instance of the app's UI) calls to leave the Claude conversation. The script calls it with `fullscreen` directly inside a click or key handler. With a recent click or key press in the view, Claude opens the view in the side panel where that panel can open, and the mode there is also `fullscreen`. Without one, Claude refuses the request. In this TypeScript, `app` is the `App` instance and `expandButton` is a button in the view:

```ts
expandButton.addEventListener("click", async () => {
  const { mode } = await app.requestDisplayMode({ mode: "fullscreen" });
  console.log(`Claude set the display mode to ${mode}`);
});
```